Someone reviewing an html-plan page can reject a proposed call without writing anything: hovering over or tapping a marked row reveals a strike button and a comment button. Whatever is nested under a struck row goes with it, and the answer sent back lists what was struck. Authors can show the touched files in a pane by adding `files`, and attach another block to a row with `<template for="symbol">…</template>`. About 15 rows is the limit the skill sets for a single tree. These features belong to `doc-calls` in html-plan, a plugin in Anthropic's claude-plugins-community repository.

```
?   trackScheduled()    @ web/src/metrics.ts:14    -- proposed; strike it if not wanted
```